In `/oss-review`, the open source license compliance skill of Anthropic's claude-for-legal ip-legal plugin, 🟠 High is the second of four severity levels. It applies when weak copyleft, meaning licenses with file-level or library-level source disclosure, carries obligations the team hasn't set up for, such as file-level disclosure or NOTICE requirements. It also applies to a dual-licensed package where the chosen license is ambiguous, and to a package whose license file says one thing while its file headers say another.